**Q: Two of our customers both want `incident.created` with `{ "severity": "P1" }` over MCP webhooks. Will the second subscribe overwrite the first?**

It won't. In SEP-3415, the MCP Events Extension proposal created 2026-10-05, the event `name` and its `arguments` make up only half of the key that identifies a webhook subscription. The full key is `(principal, delivery.url, name, arguments)`, where `principal` is the server's identifier for the authenticated caller and `delivery.url` is the callback address that receives the POSTs.

Because the key includes those two values, two tenants that call `events/subscribe` with the same `(name, arguments)` get distinct subscriptions. An existing subscription is refreshed and updated in place only when all four components match. Learning the other tenant's derived `id` gains a caller nothing, since no method takes it as input.